**Only `auto` and `none` get through: why?**

Some Claude models take a request when `tool_choice` is `auto` (the default) or `none`, yet return a 400 `invalid_request_error` for `{"type": "any"}` or `{"type": "tool", "name": "..."}`. The two refused types are the forcing ones, and those models don't support forced tool use. Sending the same settings to the token counting endpoint is no way around it, because that endpoint refuses them too on these models. The identifying message reads:

```text
tool_choice: type "tool" and "any" are not supported for this model.
```